# Questions and answers: what happens to data sent in a Claude message thread

Message threads, a beta feature of Claude Platform, let a client send a conversation once and then send only new messages, because the server remembers the rest for a short time. These answers cover that remembered data.

**Which requests do these answers describe?**
They describe Messages API calls to `/v1/messages` that include the `thread` parameter. That combination is the endpoint through which message threads are used.

**What does the server hold, and where?**
It holds the conversation, the system prompt and the tools. These contents stay in memory, encrypted under a server-managed key, and are never written to durable storage.

**How long do the contents last?**
Deletion happens no more than 1 hour after the thread was last used. There is no API to list, read or delete a thread.

**Does in-memory storage make threads zero data retention (ZDR) eligible?**
No. Despite the encryption and the short lifetime, `/v1/messages` with `thread` has the status "Not eligible" for ZDR.

**Does turning threads on change anything for other ZDR features?**
It does not. An organization's use of other ZDR eligible features is unaffected by its use of message threads.

**Is the HIPAA status different?**
The status is the same: message threads are not eligible for HIPAA. Threads also don't support organizations that have HIPAA readiness enabled. The value `hipaa` in `error.details.unsupported`, on a 400 error with the code `thread_unsupported_request`, identifies that case, and the conversation can be sent in full without `thread` instead.